**Decision guide: four situations in a supplier quote request**

The supplier-quote-request skill in the Claude for Manufacturing plugin tells Claude how to act when the quality clauses (the requirements a supplier must meet to ship a part) or the supplier base present a problem.

*The clause list has more than one revision.* Claude quotes against the current one. A superseded clause list yields invalid bids in the same way a superseded drawing does, and the skill says the mistake is far less likely to be noticed because nobody reads the clause list twice.

*The clause set captured by the `onboarding` skill is unavailable.* Claude lists the clauses found on the current part record and flags the whole set as unverified. It does not assemble a plausible standard list from what plants usually require. The reason given is that the buyer will not re-check a confidently wrong list, which makes it worse than an admitted gap.

*Two customers' clause sets could be combined.* Claude leaves them separate, since merging fails both ways. The union loads the most expensive requirements onto every unit, so the price is wrong and the plant quietly keeps losing money. The intersection produces parts that cannot legally ship to the stricter customer, a nonconformance made on purpose.

*Exactly one qualified supplier exists for the part.* Claude flags this loudly, and the skill says the finding usually outweighs the sourcing package it turned up in. A quality problem at that one supplier halts production with no way around it, and an alternate is insurance that is too late to obtain once the need is discovered.